At a small insurance agency, Hollis has always called one monthly download "the carrier file." He has seen process write-ups that rename everything in consultant language, and he says he wouldn't leave something running overnight if he couldn't recognize his own job in it.

The `build-agent` skill in Anthropic's Small Business plugin, which turns a repeated manual task into a reusable skill, tells Claude to write the new skill in the owner's terms and not in generic business language. Its example matches his case: if the owner calls it "the carrier file," the skill says carrier file. The reason given is trust: "A skill full of unfamiliar vocabulary is one they will not trust to run unattended." Hollis's skill should therefore use the names he already uses for his files and steps.